The expected-value card sits at the top of the grant options chart that Claude builds in a Claude.ai chat. Of the figures on display, it is the one number that accounts for realism. It is best read against the raw total of the awards on the list: the gap between the two figures shows how much of the user's list consists of lottery tickets, meaning grants that are unlikely to come through.